# Troubleshooting: The Claude Tag API Refuses a New Bundle Credential

**Applies to:** the Claude Tag API (beta, Claude Enterprise organizations only), when adding a credential, a stored secret that Claude Tag applies to Claude's requests.

**Symptom:** `POST /credentials` is refused, and the credential doesn't appear in the Bundle.

A missing credential is expected after a refusal. The API saves nothing if any single field is rejected, so there is no partial record to delete. Work through these checks and resend the full request.

**Is the request addressed and authenticated correctly?** The URL must begin with `https://api.anthropic.com/v1/organizations/claude_tag/bundles/{bundle_id}`. The request needs an Enterprise Admin API key plus the Claude Tag API headers, and the beta header value is `experimental-claude-tag-2026-10-21`.

**Is `display_name` valid?** It has to fit on one line and can't be blank. The text `sk-ant-` is not allowed anywhere in it.

**Does a `bearer` credential repeat a header?** A `bearer` credential adds HTTP headers to Claude's request, and each name may appear only once. Case is ignored, so `Authorization` and `authorization` count as the same header.

**Does it set a forbidden header?** These names are unavailable to a `bearer` credential:

- `Connection`
- `Content-Length`
- `Host`
- `Keep-Alive`
- `TE`
- `Trailer`
- `Transfer-Encoding`
- `Upgrade`
- anything beginning with `Proxy-`

**Does a header value have stray spaces?** A `value` can't begin or end with a space, so check tokens that were pasted in.

**Is a `basic` credential missing its password?** For HTTP Basic authentication, both `username` and `password` are required. If a service takes its API key in `username` and needs no password, send `password` as an empty string rather than leaving the field out.